# Design note: entry points for a document service in Java

This note records which parts of the Anthropic Java SDK a document service calls. All of them hang off one `AnthropicClient`, named `client`.

**Batch work.** Batch processing, also called message batches, is reached through the `client.messages().batches()` namespace. It sits beneath `messages()`.

**Files going in.** Local PDFs are sent with `client.files().upload(params)`, which returns `FileMetadata`. The file is wrapped in a `MultipartField`:

```java
FileUploadParams params = FileUploadParams.builder()
    .file(
        MultipartField.<InputStream>builder()
            .value(Files.newInputStream(Paths.get("/path/to/file.pdf")))
            .contentType("application/pdf")
            .build()
    )
    .build();

FileMetadata fileMetadata = client.files().upload(params);
```

**Files coming out.** A download such as `client.files().download("file_abc123")` returns a binary `HttpResponse` from `com.anthropic.core.http`. The SDK uses that type for responses that aren't necessarily parsed as JSON. The service stores the body on disk, at a location held in `path`:

```java
try (HttpResponse response = client.files().download("file_abc123")) {
    Files.copy(
        response.body(),
        Paths.get(path),
        StandardCopyOption.REPLACE_EXISTING
    );
} catch (Exception e) {
    throw new RuntimeException(e);
}
```

| Need | Entry point |
|---|---|
| Message batches | `client.messages().batches()` |
| Upload | `client.files().upload(params)` |
| Download | `client.files().download(...)` |

The upload helper returns `FileMetadata` to its caller. The download helper consumes its `HttpResponse` inside the try-with-resources block.